A team that wants a single Zoom Video SDK product on four platforms (Android, iOS, macOS, and Unity) has three things to keep in step across all of them: token authentication, the way sessions behave, and the policies for upgrading. That aim is the subject of a use-case guide included in the Zoom plugin for Claude, which is partner-built and published in the anthropics/knowledge-work-plugins GitHub repository. The guide is titled "Native Video SDK Multi-Platform Delivery".